**When a Team or Enterprise organization can move files through Claude connectors**

HIPAA settings, zero data retention, customer-managed encryption keys, an IP allowlist, and a default workspace that keeps data outside the US are among the configurations that shut an organization out of file transfers with Claude connectors (a feature on an experimental MCP extension). For other organizations on the Team or Enterprise plan, an Owner has a step to complete. The Owner opens **Organization settings > Connectors**, finds **File transfers**, and switches on **File uploads to connectors**, **File downloads from connectors**, or the pair.